**Status of outputs from the `employment-legal` plugin**

The README for `employment-legal`, the Employment Counsel Plugin in Anthropic's anthropics/claude-for-legal repository, says: "Every output is a draft for attorney review — cited, flagged, and gated — not a legal conclusion." It divides the work in two. The plugin reads the documents, applies the team's playbook, finds the issues and drafts the memo. A lawyer then reviews, verifies and decides.